The Claude API skill is an open-source Agent Skill published by Anthropic. Like other Skills, it is a package of material that Claude uses when relevant; this one supplies up-to-date API reference material, SDK documentation and best practices for eight programming languages. Claude Code comes with it bundled. It is also available for installation from Anthropic's skills repository at github.com/anthropics/skills.